**Meeting minutes: adopting raw-schema structured outputs across three teams**

*Topic.* Whether to standardize on Claude structured outputs with plain JSON schemas, meaning that each request includes a schema and the response follows it.

**1. Platforms.** The teams deploy in different places. The feature is stable on all of these: the Claude API, Amazon Bedrock, Amazon Bedrock (bedrock-runtime), Claude Platform on AWS, Claude Models on Google Cloud (both Anthropic managed and Google managed) and Microsoft Foundry.

**2. Models already in production.** Two teams run Claude 4-generation models. The supported IDs in that generation are claude-haiku-4-5-20251001, claude-sonnet-4-6, claude-opus-4-5-20251101, claude-opus-4-6, claude-opus-4-7 and claude-opus-4-8.

**3. Other supported models, by family.**

| Family | Model IDs |
|---|---|
| Fable | claude-fable-5, claude-fable-5-1, claude-fable-5-2 |
| Mythos | claude-mythos-preview, claude-mythos-5, claude-mythos-5-1, claude-mythos-5-2 |
| Opus | claude-opus-5, claude-opus-5-5, claude-opus-5-6 |
| Sonnet | claude-sonnet-5, claude-sonnet-5-5, claude-sonnet-5-6 |
| Haiku | claude-haiku-5-5 |

**4. Data handling.** An engineer asked what the feature stores. Its eligibility for zero data retention (ZDR) is qualified, and restrictions apply to Covered Models. Neither prompts nor Claude's outputs are stored. The JSON schema is the single item cached, for as long as 24 hours after its most recent use. A second engineer asked about strict tool use, enabled with `strict: true` on a tool. It shares the grammar pipeline with structured outputs, so these terms cover it as well.

*Action.* Each team compares the model IDs in its configuration with items 2 and 3.